A configuration, in a measured latency search for a Claude API workload, is one combination of model, effort and thinking. The search, which compares many latency changes on an eval, sweeps these three settings together as model x effort x thinking. The sweep has a fixed place in the order: caching is measured first, and the configurations are swept after it, within the same stage of the search.